To control where Claude's `Write` or `NotebookEdit` tool may write in a Claude Agent SDK app, the obvious rule is the wrong one. A path rule spelled `Write(path)` or `NotebookEdit(path)` never matches a call and does nothing. Path patterns belong in scoped `Read` and `Edit` rules, and one rule type governs all of the built-in file-writing tools together. So a deny rule such as `Edit(/secrets/**)` in `disallowed_tools` also reaches `Write` and `NotebookEdit`, and the correct form is `Edit(path)`.